Last month a doctoral student trained an image model, and since then a labmate has changed the training files. He wants a way to freeze a version of the files in Domino and let a second project use the same collection.

Domino Datasets fit both needs. The marketplace listing of the Domino Data Lab plugin for Claude describes them as "high-performance, versioned filesystem storage", and the plugin's domino-datasets component covers working with them. Its topics include dataset creation, snapshots for versioning, sharing across projects, and mounting paths, given as `/domino/datasets/`. Snapshots are the topic that answers his wish to keep versions, and sharing across projects is the one that concerns the second project. The plugin is at claude.com/marketplace/plugins/dominodatalab, where "Add to Claude" adds it.